# Decision guide: fitting the runner egress rule to your Kubernetes cluster

The runner egress rule restricts Claude Code self-hosted runners to the self-hosted Agent Proxy (public beta). On Kubernetes it consists of a NetworkPolicy, `claude-runner-egress`, backed by an init container, `wait-for-egress-rule`, that delays the runner until the policy is active. Six questions settle what to change.

**Does the network plugin enforce ingress and egress policies, over IPv6 too?** It must, even when pods get only IPv4 addresses. Put the node's IPv6 addresses in the egress check script to find out.

**Do other policies cover the runner pods?** Remove any that allows them more, since policies add up.

**What reads the runners' ports?** The policy's `ingress` list admits `<monitoring-namespace>` on health port 8080. Name your namespace there, or delete the list if no in-cluster monitoring reads that port. For session metrics, extend `ports`:

```yaml
      ports:
        - port: 8080
          protocol: TCP
        - port: 9464
          protocol: TCP
```

**Where does the proxy run?** The default egress target is an `ipBlock` of `<proxy-ip>/32` on port 8443. A proxy pod in the same cluster calls for a `namespaceSelector` in its place, matching a label such as `kubernetes.io/metadata.name: agent-proxy`, with the port that the pod listens on. The Service's cluster IP belongs only in the hosts entry.

The last two questions concern this line of the init container, where `connects` attempts a TCP connection:

```bash
! connects 1.1.1.1 443 && ! connects 169.254.169.254 80 &&
```

**Can a pod outside the rule reach `1.1.1.1` on port 443?** If not, swap in an address that it can reach on 443.

**Does `169.254.169.254` still answer under your cloud's metadata control?** Remove that test only once two checks pass: no credentials or token come back, and the node's user data contains no secret.